**Is per-project cost reporting generally available, and does every Enterprise customer have it?**

No on both counts. In the Usage and Cost Analytics API, grouping by project and grouping by project tag are both in beta, with the beta header `analytics-usage-cost-2026-08-24`. Being on Claude Enterprise is required but isn't enough by itself: the organization must also have access to project tags, the labels such as `cost_code` that an organization puts on claude.ai projects.

That access condition covers grouping by project alone too, not only grouping by tag. Claude Console organizations can't use these reports, but they can break down cost by workspace with the Usage and Cost Analytics API.